The `content` object of a `tool_search_tool_result` block shows whether a search by the Claude API's tool search tool worked. When the operation fails during execution, `content` has the type `tool_search_tool_result_error` and holds an `error_code` and an `error_message`. The surrounding response still has HTTP status 200, and `tool_use_id` matches the `srvtoolu_...` ID of Claude's search call.

```json
{
  "type": "tool_search_tool_result",
  "tool_use_id": "srvtoolu_01ABC123",
  "content": {
    "type": "tool_search_tool_result_error",
    "error_code": "invalid_tool_input",
    "error_message": "Invalid regular expression pattern: missing ) at position 1"
  }
}
```